A developer maintains a legacy virtual-classroom page that runs smoothly with three pupils and slows badly as more join. His code builds a new container for each pupil and draws that pupil's video into it.

The page relies on `renderVideo()`, which is deprecated in the Zoom Video SDK for Web in favor of `attachVideo()`. For code still using it, the Zoom plugin's Video SDK Web reference (partner-built, in anthropics/knowledge-work-plugins) says to use one shared rendering control for all video streams instead of one control per participant:

```javascript
const videoContainer = document.getElementById('video-container');
const stream = client.getMediaStream();

// Render all participants to the same container
await stream.renderVideo(videoContainer, userId, width, height, x, y, quality);
```

The reference gives three reasons. Multiple rendering controls consume excessive resources, performance degrades significantly with more participants, and a single control handles internal layout management efficiently.